Code review on a fitness-coaching backend turned up a three-step repeat filter: look the event up in a set, skip it if present, otherwise insert it. One branch forgot the insert.

When tailing a Claude Managed Agents stream in Java after a reconnect, a single statement does both jobs:

```java
for (var event : stream) {
    Optional<Map<String, JsonValue>> obj = event._json().orElseThrow().asObject();
    if (!seenEventIds.add(obj.orElseThrow().get("id").asStringOrThrow())) continue;
    // handle the new event
}
```

Here `stream` comes from `client.beta().sessions().events().streamStreaming(session.id())`, and `seenEventIds` is a `HashSet<String>` filled from the session's listed history. For a new id, `add` records it and the loop body carries on. For an id already in the set, the `continue` skips the event. Iterating the stream directly requires Java SDK 3.3.0+.